When a Claude Messages API conversation contains thinking blocks, changing the advisor tool's `model` or dropping the advisor tool from `tools` can make the request fail the prefix check. Dropping the tool has extra conditions too. Those two edits are nonetheless the available fixes when a request uses async tools and its advisor model has no support for them. The API reports that mismatch as a 400 `invalid_request_error` with the text `cannot be used as an advisor in a request that uses async tools`.